A solar installer keeps its software on Amazon Bedrock and wants its site-survey agent to recall each region's permit quirks between jobs. The developer has a tutorial written for the Claude API and asks how much of it carries over.

The feature that fits is the Claude Managed Agents memory store, a persistent collection of text documents, available in beta on Amazon Bedrock. Three things differ from the tutorial:

1. **Beta header.** Memory store requests use `managed-agents-2026-04-01`. The `agent-memory-2026-07-22` header used for these calls on the other platforms must not be sent on Amazon Bedrock.
2. **Access.** The agent reaches the store through memory tools that the service runs. No directory is mounted in the sandbox.
3. **Setup.** The steps to follow are in AWS's documentation.

Prompt text from the tutorial that points the agent at a memory folder doesn't apply here.